**Side effects of attaching a customer-managed key**

*Q: We're about to attach our own KMS key to a Claude Platform workspace. I assumed this only changes how things are encrypted and everything else stays as it is. Anything I'm missing?*

Two other things can change. First, a customer-managed key (CMEK) turns off some features, so check which features a key disables before you attach it. Second, attaching the key can turn on Access Transparency for that workspace, and you have no way to turn Access Transparency off afterward. The attachment is also permanent: the key can't be detached later. For that reason Anthropic recommends reading up beforehand on what changes with a key, what a key covers, and what revoking one means.